Before writing any integration code, a backend engineer at an invoicing startup wants to register one business customer with Anthropic from a terminal and look at the result. The Claude API's Create User Profile endpoint does this: it registers an end customer and returns the ID to send on requests made for them. One curl call is enough:

```bash
curl https://api.anthropic.com/v1/user_profiles \
    -H 'Content-Type: application/json' \
    -H 'anthropic-version: 2026-10-21' \
    -H "Authorization: Bearer $ANTHROPIC_API_KEY" \
    -d '{
          "external_user_details": {
            "account_status": "active",
            "country": "US",
            "entity_type": "business",
            "onboarded_at": "2024-11-02T08:15:00Z",
            "reference_id": "user_12345"
          },
          "metadata": {},
          "name": "Example User"
        }'
```

The engineer sets `ANTHROPIC_API_KEY` first and replaces the sample values with the customer's own. `country` is two uppercase letters, an ISO 3166-1 alpha-2 code. The `external_user_details` object is not accepted under the legacy `user-profiles-2026-03-24` and `user-profiles-2026-08-18` beta headers, and this call sends neither.